A language-tutoring app keeps students in very long Claude API conversations. The developer needs to shrink the history, and is concerned about adding a pause to a live lesson.

Compaction replaces older turns with a summary that the model writes on the server. Writing that summary is itself a generation, so it takes time. The main latency lever in a long session is therefore which turn waits for the summary. The goal is to keep it off the student's path, using a background on-demand request where that form is offered.

Compaction also changes what the model sees, since the summary stands in for the original turns. The developer should check recall on an eval, for instance by testing whether vocabulary and mistakes from early in a lesson are still handled correctly after the history is compacted.